**Q: Longtime Bedrock admin here, newly responsible for Claude Platform on AWS. Are quotas, console and billing the same as what I know?**

All three change. With Claude in Amazon Bedrock, AWS manages rate limits and quotas, you work in the Bedrock Console, usage is billed as a native AWS service, and AWS is the inference data processor.

On Claude Platform on AWS, rate limits and quotas are managed by Anthropic. The console is the Claude Console at `platform.claude.com`, which you access through the AWS Console. Billing runs through AWS Marketplace instead of appearing as native AWS service usage, and the inference data processor is Anthropic. Any runbook of yours that treats AWS as the manager of Claude quotas describes Bedrock only.